**Attributing gateway requests to individual Claude Desktop on 3P users**

When requests to a self-hosted LLM gateway must be traceable to a person, and identity provider rules like MFA (multi-factor authentication) and conditional access must apply, Claude Desktop on third-party (3P) lets everyone log in with a personal work account. The identity provider issues a token, the app sends it, and the gateway has to be set up to verify three things on it: signature, audience, and issuer. This choice is single sign-on, and its dedicated setup is followed instead of the usual **Configure the app** step.